**When a new permission request arrives while you are reading one**

The request on screen stays in view when another comes in, unless the newcomer has a countdown, in which case it opens on top. Claude Code works through the rest starting from the one that has waited longest. This oldest-first ordering of waiting permission prompts was introduced on October 1, 2026, in Claude Code 2.1.287.